"Claude isn't on in this channel yet." is how the notice begins when someone mentions Claude in a Slack workspace that has been paired but not launched. The pairing already spans the entire workspace; what remains is for the Owner to complete Launch Claude Tag, the last setup step on Team and Enterprise plans. From then on, every channel Claude has joined accepts tags, except where an admin has kept Claude Tag to certain channels.